**Eli Lilly, AbbVie and Sanofi as named examples**

Accelerating scientific discovery is the purpose for which Eli Lilly, AbbVie and Sanofi, among other organizations, trust one of Anthropic's offerings, by the company's own account. The statement comes from the list of next steps that ends Anthropic's Enterprise AI Transformation Guide for Life Sciences. The offering that it names is Claude for Life Sciences.